The `onboarding` skill in the Claude for Manufacturing plugin runs a configuration interview that sets the plugin up for a plant. The expected respondent is a quality manager, a supervisor, an estimator or a plant manager, not an IT admin. The skill tells Claude to put questions in that person's language, to ask them one at a time, and to treat "I'd have to ask" as a complete answer.